**Q: A teammate says Claude Platform's workload federation is just client credentials OAuth with a secret. Is that what I send?**

No. Workload Identity Federation (WIF) on Claude Platform uses the `jwt-bearer` grant from RFC 7523. You present the OIDC JWT that your identity provider issued, sent as JSON to `POST /v1/oauth/token`. Four fields are mandatory:

```json
{
  "grant_type": "urn:ietf:params:oauth:grant-type:jwt-bearer",
  "assertion": "eyJhbGciOiJSUzI1NiIs...",
  "federation_rule_id": "fdrl_...",
  "organization_id": "<your organization UUID>"
}
```

The `grant_type` string never changes. `assertion` carries the JWT, `federation_rule_id` is the tagged ID of the federation rule to evaluate, and `organization_id` is your Anthropic organization's UUID. A `workspace_id` is also needed if the rule is enabled for all workspaces or for several. The Anthropic SDK can assemble this request for you from environment variables.